**`bundleID`, `domainID` and `targetID` in Claude Tag bundle methods (Anthropic TypeScript SDK, beta)**

`bundleID` is the first positional argument of `create` and `list` in both beta namespaces, `bundles.domains` and `bundles.targets`, under `client.beta.organization.claudeTag`. `domainID` leads in the domain methods `retrieve`, `update` and `delete`. `targetID` leads in the target methods `retrieve` and `delete`. These single-item methods do not start with `bundleID`, although their URL paths still contain {bundle_id}.

```ts
client.beta.organization.claudeTag.bundles.domains.list(bundleID, { ...params })
client.beta.organization.claudeTag.bundles.domains.update(domainID, { ...params })
client.beta.organization.claudeTag.bundles.targets.delete(targetID, { ...params })
```